# Design note: logging results of federation rule enablement (Claude API)

An internal tool enables workload identity federation rules for workspaces through `POST /v1/organizations/federation_rules/{federation_rule_id}/workspaces`, the Add Federation Rule Workspace endpoint. This note sets out what the tool records.

**On success**, the endpoint answers with a `FederationRuleWorkspace` object. The tool handles its fields as follows:

- `type` is always `"federation_rule_workspace"` and serves as a check on the parsed object.
- `federation_rule_id` and `workspace_id` are tagged IDs and together identify the log entry.
- `created_at` is a date-time giving the moment the workspace was enabled for the rule.
- `created_by_actor_id` is stored in a nullable column. When the actor that enabled the workspace is known, the value is a tagged ID of the form `user_...` or `svac_...`; otherwise it is null.
- `workspace_name` is not logged, because the display name is populated when listing and is null in the enable response.

**On failure**, the tool records the HTTP status together with `error.details.error_code` from the body. The endpoint has one specific code, `sandbox_egress_restricted`, which arrives with HTTP status 403. The handler also keeps a generic branch, since any method can return the general HTTP errors, and an archived rule produces a 400.

**After success**, the log message says "enabled" rather than "ready". Enablement skips the check on whether the rule's target service account is a workspace member, while token exchange is rejected without that membership, which is implicit only for the default workspace.